**Worked example: a non-lawyer triages a third-party document subpoena**

Suppose a company that is not a party to a lawsuit is served with a subpoena for its documents. The person handling it uses the subpoena-triage skill from Anthropic's claude-for-legal litigation-legal plugin, and the plugin's CLAUDE.md lists their role as Non-lawyer. The item's slug, its short identifier, is `vendor-docs`.

Following Step 8, the memo belongs at:

```
~/.claude/plugins/config/claude-for-legal/litigation-legal/inbound/vendor-docs/triage.md
```

Its top line is the work-product header from the plugin config's `## Outputs` section, in the version that matches the user's role.

The user turns to the immediate-actions checklist, which has six items: legal hold issued, outside counsel engaged, meet-and-confer scheduled, matter created in the log, insurance or cost-shifting analysis, and internal escalation. No hold exists yet, so the checklist says to run this command with the subpoena's scope:

```
/legal-hold vendor-docs --issue
```

Creating a matter is usually right for anything above the smallest third-party documents subpoena. The insurance or cost-shifting analysis applies if the burden is large.

So far the attorney-review gate has not applied, because triage, scoping and internal calendaring are exempt from it. That changes when the user asks for help serving objections. This is a substantive response, like producing documents, appearing for deposition or filing a motion to quash. Step 9 tells Claude to read `## Who's using this` in CLAUDE.md and, on finding the Non-lawyer role, to give this warning: "missing a deadline risks contempt, over-producing waives privilege, under-producing risks sanctions." Claude must then ask whether an attorney has reviewed the matter, and the skill forbids going further without an explicit yes.